**Q: I've been putting off the Claude for Government tenant setup wizard because I assume it has to be finished in one sitting, and that it keeps its own settings apart from the admin portal. Is that right?**

Neither is the case. You can leave the wizard at any point by using **Continue later**, so you don't need to block out time for the whole thing.

The wizard also has no separate set of settings. Each step edits the same settings as the matching page in the full admin portal. A value you enter in a wizard step is the value on the corresponding portal page, and the reverse holds too.